A florist told Claude during setup how she likes to receive her reports. A month later she asks what to promote, and she wonders whether she will have to explain her format again or end up with a plain text file.

The content-strategy skill in Anthropic's Small Business plugin tells Claude to deliver its 30-day content brief according to the owner's stored output preference and never to default to a markdown file. To find the preference, Claude checks the `Output preference` entry in the `## Business context` block.

The rule comes from the plugin's shared style guide, `shared/artifact-style.md`. The skill's default is a visual artifact, an HTML page in the house style. The florist receives a markdown file only if `md` is the preference she has stored.